`host` is the Open Cybersecurity Schema Framework (OCSF) profile that carries `actor`; a profile is an optional set of attributes. To map the `actor` object of an Anthropic Compliance API Security posture activity to OCSF 1.6.0, add `host` to `metadata.profiles` and copy `actor.type` unchanged to `unmapped.actor.type`.

```json
{
  "metadata": { "profiles": ["host"] },
  "unmapped": { "actor": { "type": "user_actor" } }
}
```